**Hook signature in a Claude Code mod? Which arguments, what order?**

There are three, in this order: `$`, `e`, `next`. The first, `$`, is the mods API, which you use for calls such as `$.ui.log`. The second, `e`, is the event itself; on `tool.call`, for example, `e.tool` holds the tool's name. The third, `next`, is the next handler for that event, and calling `next(e)` passes the event on.

In JavaScript, a hook that uses all three looks like this:

```javascript
on('tool.call', async ($, e, next) => {
  $.ui.log('Claude is about to use ' + e.tool)
  return next(e)
})
```

The hook is the function passed to `on`, and Claude Code runs it whenever the named event happens.